Asking at the beginning of a tool call, before slow work, preserves the person's time when the limit is counted from the call's start. Honoring an answer together with its `requestState` for four minutes or more covers conversations that wait nearly that long. Both habits are needed because the limit in force is invisible to the server. They are the timing practices for MCP elicitation (server requests for the person's input, specification version 2026-07-28) in Claude chat conversations.